# How to list an RBAC role's permissions with the Anthropic Terraform provider

The Anthropic Terraform provider, published at `anthropics/anthropic` and in public beta, includes a data source named `anthropic_beta_rbac_role_permissions`. It reads the permissions attached to a single RBAC (role-based access control) role. Because the provider is pre-release software, Anthropic notes that breaking changes may require configuration updates.

**Step 1: identify the role.** The data source needs exactly one argument, `rbac_role_id`, a String holding the ID of the RBAC Role.

**Step 2: decide whether to cap the result.** An optional Number, `max_items`, limits how many items are fetched. Leaving it out, or setting it to 0, retrieves every item.

```hcl
variable "rbac_role_id" {
  type = string
}

data "anthropic_beta_rbac_role_permissions" "role" {
  rbac_role_id = var.rbac_role_id
  max_items    = 50
}

output "actions" {
  value = [for p in data.anthropic_beta_rbac_role_permissions.role.items : p.action]
}
```

**Step 3: read the results.** Permissions come back in `items`, a read-only attributes list. Every entry has two parts. The String `action` says what the permission grants on the resource, and the `resource` attributes say what the permission applies to.

**Step 4: work out the kind of resource.** The provider's reference describes `resource` as a tagged union, a value that takes one of several shapes: `type` names the kind of resource and determines which identifier fields are present. Five read-only attributes are nested under `items.resource`:

- `all_connectors`
- `connector`
- `connector_scope`
- `connector_tool`
- `organization`

With the cap of 50 shown above, the `actions` output lists at most 50 action strings for the role.